**Loading a plugin enabled in `./shared` with a narrowed source list**

Suppose a plugin is set to `true` under `enabledPlugins` in a settings file inside `./shared`, which you add to Claude Code with `--add-dir`. If the session loads only the `user` source, as with `claude --setting-sources user --add-dir ./shared`, both settings files in that directory go unread. The fix depends on where the `true` lives:

```shell
# the true is in settings.json
claude --setting-sources user,project --add-dir ./shared

# the true is in settings.local.json
claude --setting-sources user,project,local --add-dir ./shared
```

Both commands work by adding sources to the `--setting-sources` value.